**Spotting failed and slow hooks in Claude Code**

A `PreToolUse` hook that ends with an error doesn't block the tool call it ran for. Claude Code 2.1.359, released January 5, 2027, began warning about that outcome in Claude Desktop and VS Code. For timing questions, such as which hook took longest, the release added per-hook durations to OpenTelemetry data. They appear on the `hook_execution_complete` event as `hook_durations`.